**Q: Hi, I'm new to Managed Agents. I'm setting up an agent on Amazon Bedrock with Terraform, and I'd like to control whether its file reads and web fetches need someone's sign-off. Where does that go?**

That belongs in `permission_policy`. In the Anthropic Terraform provider's `anthropic_beta_bedrock_agent` resource, the `grep`, `read` and `web_fetch` entries under `tools.agent_toolset_20260401.configs` each accept this optional attribute. It controls whether calls to that tool are auto-approved or require confirmation. Inside it are three optional nested attributes: `always_allow`, `always_ask` and `auto`. Because the policy is set per tool, `read` and `web_fetch` can have different ones.

```terraform
configs = [
  { read      = { permission_policy = { always_allow = {} } } },
  { web_fetch = { permission_policy = { always_ask = {} } } },
]
```